**Q: Users open the Claude Office add-in and go straight to chat. Can I show them the connection form first?**

Yes, by setting `auto_connect=0` in the add-in's manifest. Landing directly in chat is the default whenever every field for a provider is already set in the configuration; the add-in skips the connection form in that case. With `auto_connect=0`, users see the form first, prefilled, and connect with one click. The key goes alongside your provider keys when the claude-for-msft-365-install plugin's script builds the manifest:

```bash
node "${CLAUDE_PLUGIN_ROOT}/scripts/build-manifest.mjs" office manifest.xml \
  gcp_project_id=<value> \
  gcp_region=<value> \
  auto_connect=0 \
  ...
```